**Q: A colleague insists Section 230 clearly protects us for content our AI feature generates. Would the claude-for-legal product-legal plugin agree?**

It would not treat that as settled. The plugin's currency watch file, `references/currency-watch.md`, lists Section 230 under platform and intermediary liability and says that any reliance on §230 for AI-generated content is contested. The file also notes that the US Supreme Court has taken cases on Section 230, so the latest status should be checked. It does not state how those cases came out. The entry dates from the file's verification on 2026-05-10, and the plugin presents all of its output as a draft for attorney review, not a legal conclusion.